Elena founded a twelve-person software company and handles sales records, sprint planning and vendor contracts herself, though she has no legal training. She wants to know how much of this Claude could be taught to help with.

Claude Skills, playbooks that teach Claude workflows, can capture how an organization works, enable specialized expertise a person doesn't have, or work together on complex workflows. A CRM automation skill creates contacts, updates opportunities and maintains data standards. A sprint planning skill calculates team velocity and allocates capacity. A legal contract review skill evaluates agreements against standard terms, identifies risky clauses and suggests protective language. Other examples cover SEO content, music composition and report automation. Elena could also build a skill reviewer skill, which evaluates another skill's effectiveness, suggests improvements to its instructions, identifies missing edge cases and recommends structure changes.